**Q: When does Claude Enterprise's Auto use Opus 5.5?**

At its beta launch on December 14, 2026, Auto, the model router for Claude Enterprise, assigned Claude Opus 5.5 to multi-step or high-stakes work. Anthropic's examples were data analysis, and strategy and planning. The router judged this from the type of work in the first message of a chat, sending short, simple tasks to Claude Haiku 5.5 and everyday work to Claude Sonnet 5.5 instead. Anthropic said that how Auto matches models to tasks may change over time, including as new models become available.